An admin screen for a piano teachers' marketplace shows which lesson plans have been sent to Anthropic for Claude to read. The developer refreshes that inventory only once a week and never removes outdated plans, worried that each lookup or removal adds to the invoice.

That caution is unnecessary with the Claude Files API, which stores files that Messages API requests later reference by `file_id`. Its upload, list and delete operations are free. Charges arise when a file's content is used in a message, where it is billed as input tokens. In the Python SDK (0.124.0 or later, no beta header), these calls cost nothing:

```python
import anthropic

client = anthropic.Anthropic()
for f in client.files.list():
    print(f"{f.id}: {f.filename} ({f.size_bytes} bytes)")

client.files.delete("file_011CNha8iCJcU1wXNR6q4V8w")
```

The number to watch in the budget is how much lesson-plan content goes into messages. The Files API is unavailable on Amazon Bedrock and Google Vertex AI.